**Q: If I send `/model` to a background session that's still working, I have to wait for its turn to finish before it switches, don't I?**

Not since Claude Code 2.1.290. That October 5, 2026 release changed how three commands behave when you send them from `claude agents` to a busy background session: `/model`, `/effort` and `/rename`. Previously they applied when the turn ended. After the change they apply right away. No confirmation step appears either, so check the model, effort level or name you are sending before you submit it.